**Brand new to the Claude API. Is fast mode something I apply for, or can I just start using it?**

That depends on the model and on your organization's usage tier. Fast mode means sending requests with `speed: "fast"`, and those requests have their own rate limits. Some Claude models come with a default fast mode rate limit on the usage tiers that qualify. For those models, on those tiers, you don't need to request fast mode access.

The Rate limits page in the Claude Console (`platform.claude.com/spending/rate-limits`) shows your tier and limits. Two conditions are worth knowing up front: fast mode is in research preview for Claude Opus 5, and fast mode is not available on Claude Platform on AWS.